Helen, a bookkeeper, wants the invoice checklist Claude made to live in its own window, but she can't find how.

Install as app, in beta, does this. She opens the artifact in the main Claude Desktop window, opens its title menu or right-clicks it, selects "Install as app," and selects "Install." The option may sit under Details, and it also appears under Share. An artifact can build its own install button if asked. Claude asks for confirmation on every path.

If the option is missing, she should update Claude Desktop: Claude > Check for Updates on macOS, or Help > Check for Updates under the menu button (☰) on Windows. On Team and Enterprise plans, she should ask an owner whether it's turned on. Some artifacts can't be installed: those made from a template such as Docs, Slides, or Sheets, legacy artifacts, and live artifacts from Claude Cowork.